**Q: I'm new to this. Hebbia mentions a "knowledge graph." What actually goes into it? Our information is scattered between a CRM and piles of documents.**

The knowledge graph is the capability of Hebbia, a financial services AI platform powered by Claude, that connects a firm's data. It covers both structured and unstructured data, and Hebbia's Claude Marketplace listing names five kinds: CRM, portfolio, financials, filings, and documents. Your CRM and your documents both appear on that list.

The listing also makes a competitive claim about connectivity: "Hebbia has the largest set of financial data integrations on the market." That statement is the listing's own claim about the product.